# Pull request: prepare our session client for async tools

**Product:** Claude Managed Agents (beta, header `managed-agents-2026-04-01`)

**Why.** We want to use async tools, where the agent's scripts make calls that can stay open. Our sessions use a self-hosted sandbox, permission policies, workflow runs, defined outcomes and session webhooks. All five are supported with async tools, but several need changes on our side.

**Rollout order.** The sandbox worker update ships first. Self-hosted sandboxes work with async tools only after the worker has been updated, so please don't enable the feature ahead of that deploy.

**Changes in this PR**

1. *Webhook handler.* It assumed one webhook for every call. With async tools a call might get no webhook, so the handler no longer counts as a complete record of calls.
2. *Outcome sender.* We used to send `user.define_outcome` at any moment. The server rejects it with a 400 error while the session is at `requires_action`, so the sender now skips that state. While the session is `running` the event is accepted but held until the turn ends. The outcome evaluation also waits for the end of the turn, so our timer no longer flags that delay as a fault.
3. *Late results on workflow runs.* A workflow run has its own thread. As soon as the server accepts that thread's result, it ends the thread's scripts and closes their calls. If our tool finishes afterwards and we send its result, the request can return 400 once the thread is archived. The client now checks for this case before it raises an alarm.

**For reviewers.** Please look closely at item 3. Only results for calls on a finished run's thread should be treated as expected failures.